Keeping `main.py` inside a `src` folder, apart from the other inputs, takes a single setting in Claude Managed Agents (beta). The target location in the sandbox is `/mnt/session/uploads/src/main.py`. Of that path, `/mnt/session/uploads/` is the session's uploads directory, under which mounted files are rooted, and `src` is a parent directory that the platform makes on its own. What the developer supplies is the remainder, `/src/main.py`, as the `mount_path` of the file's entry in the `resources` array.